Update Google-Managed Project Data Controls is a beta endpoint of the Claude API, called as `POST /v1/organizations/providers/google/projects/{project_number}/data_controls`. It works on a Google Cloud project's data controls, which are the encryption key and storage bucket settings for Claude on Google Cloud's Agent Platform. A call can switch a control on, switch it off, or change which key or bucket is set for a region. The update is partial: any control or region that the request does not mention keeps its current setting.